**Questions and answers: the customer's own words in the review-reputation skill**

*Where does the review-reputation skill in Anthropic's Small Business plugin find wording to quote?*
Two optional connections supply it: Zoho Desk, a support desk that holds complaints as customers wrote them, and Gmail, whose threads contain complaint and praise language. Web research on publicly visible Google, Yelp and Facebook reviews is always available, and so are pasted or exported reviews, which the skill ranks as the best there is.

*How is email searched?*
Claude searches the run's date window with a deliberately wide seed list:

```
refund  cancel  unhappy  issue  problem  disappointed  frustrated  broken
late  slow  wrong  missing  never again  took forever  thank you  lifesaver
recommend  great job
```

It is told to pull the subject line and one or two sentences in the customer's own words, enough to quote verbatim later.

*Why is the list so broad?*
The skill reasons that customers rarely use the word "disappointed" and tend to write "took forever" or "never again." Over-inclusion is cheap because theme extraction filters the noise, whereas a narrow keyword list silently loses whole themes.

*How are quotes obtained from Zoho Desk?*
A `getTickets` call comes first, sorted by `recentThread`, with `receivedInDays` at 30 or 90 to match the window. `getThreads` then retrieves the verbatim text of tickets whose subject reads as a complaint. A separate call, `getTicketsMetrics`, supplies the header's open, overdue and on-hold counts.

*Is there a known parameter pitfall?*
Yes. `getTickets` rejects `include`, so extra fields are requested with `fields`.